# Decision guide: full, single-dimension or theme prompt for frontend design

The Claude Cookbook guide "Prompting for frontend aesthetics" (October 21, 2025) offers three kinds of design guidance for generating frontends with Claude. Its notebook calls `claude-sonnet-5-5` through the Anthropic Python SDK. Each kind of guidance is a string appended to `BASE_SYSTEM_PROMPT`, the notebook's prompt that sets the engineer role, tech stack and output format. The helper `generate_html_with_claude(system_prompt, user_prompt)` streams the response, extracts the HTML, saves it and opens it.

| Your need | Prompt to append |
|---|---|
| Distinctive design in general | The full aesthetics prompt |
| One aspect improved, the others unchanged | A single-dimension prompt |
| Consistent theming across generations | A theme-constraint prompt |

**General use.** The full aesthetics prompt covers typography, color, motion and backgrounds together and serves well as a baseline.

**Targeted control.** The other two rows are forms of isolated prompting, which means prompting on one dimension (typography, color or motion) or fixing one theme. Isolated prompting gives faster generation times and more predictable outputs.

**One aspect only.** For better fonts without changing anything else, append `TYPOGRAPHY_PROMPT`, whose guidance is wrapped in `<use_interesting_fonts>` tags:

```python
USER_PROMPT = "Create a SaaS landing page for a project management tool"
generate_html_with_claude(BASE_SYSTEM_PROMPT + "\n\n" + TYPOGRAPHY_PROMPT, USER_PROMPT)
```

**One look across many pages.** A theme constraint locks in an aesthetic. The guide's example, `SOLARPUNK_THEME_PROMPT`, sits inside `<always_use_solarpunk_theme>` tags. It asks for warm, optimistic palettes of greens, golds and earth tones, organic shapes mixed with technical elements, nature-inspired patterns and textures, a bright and hopeful atmosphere, and retro-futuristic typography.

```python
generate_html_with_claude(
    BASE_SYSTEM_PROMPT + "\n\n" + SOLARPUNK_THEME_PROMPT,
    "Create a dashboard for renewable energy monitoring",
)
```